**What Descript can do, per its Claude marketplace listing**

Descript, the video and podcast editor offered as a plugin for Claude, has five capabilities named in its Claude marketplace listing. It can transcribe recordings, remove filler words and retakes, improve audio, add captions, and apply brand styles. The user directs this work from Claude by describing the edit that they want.